To keep placeholder graphics from shipping when a Canva template has more image slots than the brief has photos, Claude is told to raise the shortfall with the owner and offer three options: reuse the same photo across all slots, have the owner send more photos, or pick a single-image template. Generation does not start until the owner chooses. The gap shows up when the asset manifest is built slot by slot; one row per design, such as "Carousel — needs Hero_Image", is the pattern to avoid. This guidance belongs to the social-content-engine skill in Anthropic's small-business plugin.